When a session that uses in-app AWS sign-in starts on Amazon Bedrock or Claude Platform on AWS, Claude Desktop on third-party (3P) creates a place for its short-lived AWS credentials files and removes it at session end. Three further events trigger a sweep of the whole directory: every launch, every quit, and the user signing out of the inference provider. Access is owner-only, through per-user ACLs on Windows and mode `0700` on macOS. The path, inside the application-data directory, is `ccd-session-secrets/<session-id>/`. Sessions on Google Cloud's Agent Platform put nothing in it.